Whether you write a filter for non-session work depends on what receives items from a self-hosted Claude Managed Agents queue. Passing each claimed item to the SDK worker's `handle_item` means the filtering is already done for you. Launching containers from your own dispatch code moves that duty to the orchestrator, which should start nothing for items that are not sessions. In Python the test is:

```python
skip = work.data.type != "session"
```